Michael Griffiths, Senior Director, Data Science at ASAPP, described the cost of the redaction process that ASAPP needed with its earlier AI provider, which removed sensitive information from requests and reinserted it into responses. In Anthropic's case study he said: "This redaction process introduced errors that impacted the quality of our AI interactions." He added: "The modified text made it harder for the AI to reason correctly and generate appropriate responses."